`event_deltas[]` is the query parameter that opts a Claude Managed Agents stream connection into live previews, repeated once for each event type to preview. It accepts exactly two values, `agent.message` and `agent.thinking`, and a request may carry at most 100 values. A 400 error that names `event_deltas` means one of those rules was broken: the request included some other value, or it included more than 100.